A travel research assistant runs in a custom harness, the code around the model, that lets it launch subagents: helper agents that each take a piece of the work. After the switch to Claude Opus 5, a simple question about a museum's opening hours launches several helpers, and the answer arrives slower and costs more.

Claude Opus 5 delegates to subagents more readily than prior models. Delegation pays off for genuinely independent, sizeable tracks of work, such as researching five cities separately. Applied to small tasks, it multiplies cost and time.

A harness that supports subagents has two remedies. The developer can give explicit guidance in the prompt on which scenarios warrant delegation, or can set deterministic caps, meaning fixed limits on how many agents can be launched.